Priya maintains an inventory tool server that runs on each warehouse analyst's laptop. Her team wants to host it centrally, and she fears that moving it onto the network means redesigning what every message means.

In the Model Context Protocol (MCP) specification revision 2026-07-28, that move changes only the transport. A transport is a binding, and it defines three things: how messages are framed and delivered, how request metadata is carried, and how cancellation and termination are signaled. It does not define what messages mean. Protocol semantics and message patterns belong to the core protocol and are identical on every transport.

Priya can therefore keep the logic that interprets requests and produces responses. When she moves from stdio to Streamable HTTP, she reworks framing, delivery, metadata carriage, and the signals for cancellation and termination.